**I'm new to genomics and trying to understand Joseph Powell's lab at Garvan. What question is it trying to answer, and what data does it have to work with?**

Professor Joseph Powell of the Garvan Institute of Medical Research told Anthropic that his research targets one challenge: how genetic differences between people functionally act to cause disease. He named two uses for that knowledge. It can guide the right therapies to patients and, most importantly in his view, it can speed up the identification of new targets for drug development.

As for data, his team generated genomic information on individual cells from tens of thousands of people, which Powell put at hundreds of terabytes. He said the team was using AI tools to accelerate the analysis of that data.